Amara, a site reliability engineer comfortable with Bash, wants a compact readout of model, folder and context usage in Claude Code. Her first attempt printed a very long path and the word "null" where a number belonged.

A typical Bash script for the Claude Code status line, the bar that displays a script's output, avoids both problems. It reads the JSON session data from stdin and extracts fields with `jq`, a command-line JSON parser she may need to install:

```bash
#!/bin/bash
input=$(cat)
MODEL=$(echo "$input" | jq -r '.model.display_name')
DIR=$(echo "$input" | jq -r '.workspace.current_dir')
PCT=$(echo "$input" | jq -r '.context_window.used_percentage // 0' | cut -d. -f1)
echo "[$MODEL] ${DIR##*/} | ${PCT}% context"
```

The `// 0` provides a fallback when the percentage field is null, and `${DIR##*/}` extracts just the folder name from the working directory. Bash scripts like this one work on macOS and Linux.